`product_surface`, owner, and organization are the metadata that both session families in Anthropic's Compliance API share. Remote (cloud) sessions add status, timestamps, and `scheduled_task_id`, from the list endpoint. Local sessions (on users' machines) give the owner as `user.id` and email address and add workspace, `created_at`, and `updated_at`, from the list and retrieve endpoints. A local session carries no `status`.